Tenants upload scans to a property manager's portal, which forwards them to Claude. Some uploads are half-finished files, and others are the wrong kind of file with a renamed extension. Gustav sees HTTP 400 on those submissions.

The Claude API's Messages API (`POST /v1/messages`) returns `media_processing_failed` in `error.details.error_code` when an image or document is corrupt, is not the kind of file that its block takes, or cannot be rendered. The error's `paths` lists the affected blocks. Gustav replaces or removes each one and then retries.

One exception matters if he counts tokens first. Token counting stops at the first PDF that fails and then lists only that block. A single entry in `paths` during token counting does not prove that the remaining PDFs are sound.